`exclusivity` and `most_favored_nation` are separate columns in the "M&A Diligence — Standard" schema of Anthropic's claude-for-legal tabular-review skill. The `exclusivity` column, labeled "Exclusivity / Non-Compete", asks whether either party is restricted from competing or contracting with others. The `most_favored_nation` column, labeled "MFN / Pricing Protection", has the options `none`, `mfn_pricing`, `price_matching` and `benchmarking_right`.

```yaml
    - id: exclusivity
      label: "Exclusivity / Non-Compete"
      type: classify
      options: [none, exclusive_supplier, exclusive_customer, non_compete, non_solicit, territory_restriction, most_favored_nation]
```